**I can't find a delete tool among the Task tools in the TypeScript Agent SDK. Are tasks permanent once Claude creates them?**

They can be removed, and `TaskUpdate` does it. That tool patches one task, chosen by the required `taskId`, and setting `status` to `"deleted"` removes the task. The other accepted statuses are `"pending"`, `"in_progress"` and `"completed"`. All fields apart from `taskId` are optional:

```typescript
type TaskUpdateInput = {
  taskId: string;
  status?: "pending" | "in_progress" | "completed" | "deleted";
  subject?: string;
  description?: string;
  activeForm?: string;
  addBlocks?: string[];
  addBlockedBy?: string[];
  owner?: string;
  metadata?: Record<string, unknown>;
};
```

From SDK v0.3.268, the Task tools appear by default only on Claude Opus 4.7, Claude Sonnet 4.6, Claude Haiku 4.5 and earlier models, with an opt-in needed elsewhere. They give way to `TodoWrite` when `CLAUDE_CODE_ENABLE_TASKS=0` is set.